IDs that begin with `sevt_` turn up in two places when a blocked subagent is reported in Claude Managed Agents (beta). One, such as `sevt_01ABC...`, is the report's own `id`. Others, such as `sevt_01XYZ...`, sit in `event_ids` and point to pending events:

```json
"stop_reason": {
  "type": "requires_action",
  "event_ids": ["sevt_01XYZ..."]
}
```

The report also has an `agent_name` like `code-reviewer` and a `session_thread_id` like `sthr_01DEF...`. It appears on the session-level stream, the primary thread, as a `session.thread_status_idle` event.